An engineer setting up a contract-drafting tool opens the Foundry portal to deploy Claude Opus 5.6 and can't find a version that runs on Azure infrastructure.

None exists. In Claude in Microsoft Foundry, some models are available only hosted on Anthropic, where an Anthropic-operated service runs inference on Anthropic infrastructure. The group covers Claude Fable 5.2, 5.1, and 5 (`claude-fable-5-2`, `claude-fable-5-1`, `claude-fable-5`) and Claude Mythos 5.2, 5.1, and 5 (`claude-mythos-5-2`, `claude-mythos-5-1`, `claude-mythos-5`), the Mythos models having limited availability. It also covers Claude Opus 5.6, 4.7, and 4.6 (`claude-opus-5-6`, `claude-opus-4-7`, `claude-opus-4-6`), the deprecated Claude Opus 4.5 (`claude-opus-4-5`), and Claude Sonnet 4.6 (`claude-sonnet-4-6`).

The engineer can deploy Claude Opus 5.6 hosted on Anthropic, or choose a model such as Claude Opus 5.5 (`claude-opus-5-5`) that also offers Azure hosting.